**Q: We call Claude on Google Cloud with impersonated credentials, and the default credential chain isn't what we want. Where does our own Google auth object go?**

Pass a `GoogleAuth` or `AuthClient` from `google-auth-library` to the `AnthropicGoogleCloud` constructor. Doing so overrides the default credential chain in `@anthropic-ai/google-cloud-sdk`, the TypeScript SDK for Claude Models on Google Cloud (Anthropic managed), and impersonated credentials are one reason to do it. The options are named `googleAuth` and `authClient`. This example uses `googleAuth`:

```ts
import { AnthropicGoogleCloud } from '@anthropic-ai/google-cloud-sdk';
import { GoogleAuth } from 'google-auth-library';

const client = new AnthropicGoogleCloud({
  project: 'my-gcp-project',
  workspaceId: 'wrkspc_...',
  googleAuth: new GoogleAuth({ scopes: 'https://www.googleapis.com/auth/cloud-platform' }),
});
```

These options rank above Application Default Credentials, though a `bearerTokenProvider` takes precedence over them if you also supply one.